**Q: I keep typing "check CI again" into Claude Code every few minutes. Can it do that polling by itself?**

It can, with loop. Loop is the Claude Code feature that runs a prompt on an interval between turns, and the interval is either fixed or self-paced. It's meant for polling something external, like a CI run or a deploy, and acting when the state changes. The two kinds stop differently. Press Escape to stop a self-paced loop while it waits for its next run. A fixed-interval loop continues until you ask Claude to cancel it or seven days pass.